**Q: In my Go service I double the output limit every time I resume a paused turn. It's `claude-sonnet-5` on Claude Models on Google Cloud (Google managed), with prompt caching. I read that the limit is allowed to change, so this is fine, right?**

Your setup is an exception. Resumable Messages (beta) generally lets a resuming request change `max_tokens`. With prompt caching on Claude Models on Google Cloud (Google managed), the usual instruction is to put `messages` before `resumption` and other changing top-level fields. With the Python, Go, Java, or PHP SDK, you keep the limit identical for the whole turn instead of ordering fields. Choose one value at the start and reuse it on every resume.

| SDK | Name |
|---|---|
| Python | `max_tokens` |
| Go | `MaxTokens` |
| Java | `.maxTokens()` |
| PHP | `maxTokens` |